Three layout habits help a Claude API message thread get stored when you rebuild it from a threshold compaction (beta) summary. Put the `compaction` block in an `assistant` message. Send nothing ahead of that message. Never finish the request on an `assistant` message that holds other content. Break one and the API might answer without saving. A create request that retains earlier messages before a block with a summary is definitely left unsaved, and its response doesn't say so. The symptom arrives one step later, as a 404 error on the continue request.